**Q: Can I make a Zoom RTMS transcript stick to English rather than switching languages on its own?**

Yes. The transcript media handshake supports explicit control of Language Identification (LID). In the example from the RTMS connection reference in the partner-built Zoom Plugin for Claude, a msg_type 3 message with `media_type: 8` (TRANSCRIPT) carries the settings in `media_params.transcript`:

```javascript
mediaWs.send(JSON.stringify({
  msg_type: 3,
  protocol_version: 1,
  meeting_uuid: idValue,
  rtms_stream_id: streamId,
  signature,
  media_type: 8, // TRANSCRIPT
  media_params: {
    transcript: {
      content_type: 5,   // TEXT
      src_language: 9,   // English
      enable_lid: false  // Lock to src_language instead of auto-switching
    }
  }
}));
```

Here `content_type: 5` means text and `src_language: 9` means English. Setting `enable_lid: false` locks the transcript to `src_language` instead of letting it auto-switch.